Traffic to a payroll software company's website is healthy, but few visitors fill in the demo form. The growth marketer has dozens of pages and time to rework only a few, so he needs a way to decide where to start.

Webflow includes three built-in capabilities aimed at this question: analytics, conversion optimization, and Answer Engine Optimization (AEO) visibility. Its listing on the Claude Marketplace groups them under "Drive conversion" and says that with them "you know which pages to fix to turn more visitors into leads." The promise of more leads is the listing's claim. The three tools are part of Webflow itself, so on a Webflow site the marketer would look at analytics, conversion optimization, and AEO visibility to choose the pages he fixes first.